**Q: I already catch `spare.claimed`, so I figured my `for await` loop over the claimed query was safe. Why does it still throw?**

Catching `spare.claimed` doesn't cover the loop. With `prewarm()` in the TypeScript Agent SDK (alpha, v0.3.282 or later), a spare Claude Code process is bound to a session by `spare.claim()`, which returns a query. When the claim is refused, that query first yields the error result as a message and then throws. Put the iteration inside `try`/`catch` as well:

```typescript
const claimedQuery = spare.claim({
  prompt: "What files are here?",
  options: { cwd: "/path/to/project" },
});

try {
  for await (const message of claimedQuery) {
    console.log(message);
  }
} catch (error) {
  console.error(`Session ended with an error: ${error}`);
}
```

Keep both handlers: `spare.claimed.catch` reports the failed claim, and the `catch` block handles the throw from the query.